Samuel, a data engineer at a farm-equipment marketplace, has defined his agent and wants to try it right now, then run it against his test cases. He needs a place for the work to execute and a way to start each run.

In Claude Managed Agents, as mapped by the launch-your-agent skill, two calls cover this:

```
POST /v1/environments
POST /v1/sessions
```

The first creates an environment, which holds the packages and networking settings for the sandbox and which the skill describes in `environment.json`. The second creates a session, which corresponds to a single run. Sessions serve on-demand runs and also every eval run, so Samuel's quick trial and his test runs all go through `POST /v1/sessions`.

The skill keeps the IDs in `IDS.env`, next to `LAUNCH.md` in the build kit, so that is where Samuel looks them up.